**Q: For Xero receivables, business-pulse calls `get_contacts_and_receivables`, doesn't it? The name fits.**

No. The business-pulse skill in Anthropic's Small Business plugin notes that `get_contacts_and_receivables` is deprecated in the Xero server and says not to call it. Receivables, accounts receivable aging and overdue invoices come from `get_aged_receivables`, with each overdue item named by customer, amount and days overdue.

Two other Xero tools complete the Cash & Finance mapping. `get_cash_position` supplies the cash or bank balance, playing the same role as the QuickBooks cash read. `get_profit_and_loss` supplies month-to-date revenue and the P&L trend, comparing the current month with the prior one.